**Changed our TRES Finance strategy to LIFO. Why hasn't it taken effect?**

Cost basis probably hasn't been recalculated yet. According to the tres-cost-basis skill in the TRES Finance plugin for Claude Code, configuration changes take effect only after cost basis is recalculated. This applies to a new strategy such as LIFO (last-in, first-out), to reevaluations that adjust the fair market value of lots, to spec-ID rules that pick which lot is disposed of, and to fiat edits. For that reason the skill tells Claude to remind the user about recalculation after any such change. Before triggering the recalculation, Claude is told to check the current status and to confirm with you.